`bash_code_execution_tool_result` is only the outer layer of a Bash result from the Claude API's code execution tool. Its `tool_use_id` equals the `id` of the `server_tool_use` call it answers. One level down, `content` is an object of type `bash_code_execution_result` with `stdout`, `stderr`, `return_code`, and a second `content` field listing captured files. For `ls -la | head -5` that list is empty (`stdout` shortened here):

```json
{
  "type": "bash_code_execution_tool_result",
  "tool_use_id": "srvtoolu_01B3C4D5E6F7G8H9I0J1K2L3",
  "content": {
    "type": "bash_code_execution_result",
    "stdout": "total 24\n...",
    "stderr": "",
    "return_code": 0,
    "content": []
  }
}
```